**`EventDeltas: true`? Trying to switch on incremental text for a Claude Managed Agents stream in Go.**

`EventDeltas` isn't a boolean. In the Anthropic Go SDK it is a slice of `anthropic.BetaManagedAgentsDeltaType`, set when you open the session's event stream, and its entries name the deltas you want. The entry `"agent.message"` requests the ones behind live previews, which show an agent message's text as it arrives.

```go
stream := client.Beta.Sessions.Events.StreamEvents(ctx, session.ID, anthropic.BetaSessionEventStreamParams{
    EventDeltas: []anthropic.BetaManagedAgentsDeltaType{"agent.message"},
})
```

To turn the resulting `event_delta` events into readable text, declare `var acc anthropic.BetaManagedAgentsEventAccumulator`, run `acc.Accumulate(event)` for every event on the stream, and fetch the text so far with `acc.AgentMessageText(event.EventID)`.